Looking up one agent by ID from a terminal means addressing a beta resource of the Claude API. Agents share that status with sessions, environments, deployments, vaults and memory stores, and the Anthropic CLI (`ant`) files all six behind a common prefix on the resource name. That prefix is `beta:`, so the lookup for an ID beginning `agent_01` is written as follows.

```sh
ant beta:agents retrieve --agent-id agent_01...
```